A general counsel evaluating an NDA triage tool asks a pointed question: who decided what counts as acceptable? Her team has its own views on one-way agreements and required exceptions, and she does not want someone else's limits imposed on it.

In Anthropic's commercial-legal plugin (anthropics/claude-for-legal), the nda-review skill leaves those decisions to the team. Its detailed check reference lists only the categories to examine, such as mutuality, the definition of Confidential Information and carveouts. It does not hardcode thresholds.

Whether a check lands in GREEN (route to signature), YELLOW (a lawyer looks at specific items) or RED (stop and talk to legal first) is determined by the team's positions in `~/.claude/plugins/config/claude-for-legal/commercial-legal/CLAUDE.md`. To change how a given term is sorted, her team changes the playbook position recorded in that file.